A florist's order-taking assistant runs on the Claude API. Its sync job saves the end time of each run and starts the next query exactly there. That works for most activity types, but the developer wonders whether a slow record of an Anthropic staff view could slip behind the saved time.

It could. The Compliance API Activity Feed usually has a 1-minute indexing lag, which Access Transparency events do not follow. An `anthropic_access` (human view) or `cmek_preserve` (preservation) event usually becomes visible shortly after its `created_at`, yet it can appear up to 2 business days later.

The fix is to overlap consecutive `created_at` windows by at least 2 business days for these two types. If the last window ended Monday at 00:00, the next `created_at.gte` goes back to the previous Thursday at 00:00 or earlier. Repeated events can be dropped by their unique `id`.